**I enabled `compact_20260112` with default settings on a thread and it's rejected. Which setting is missing?**

`pause_after_compaction` defaults to `false`, and message threads require it to be `true`. Threads are the Claude API beta (header `message-threads-2026-08-12`) that holds a conversation server-side. They accept compaction at a token threshold in one form only: the `compact_20260112` edit, with `pause_after_compaction` set to `true` and no `instructions`. Custom `instructions`, or leaving the pause at its default, gets a 400 error like any other form.

Platform matters too. The supported form is available on the Claude API, Claude Platform on AWS, and Claude in Microsoft Foundry. Claude Models on Google Cloud (Anthropic managed) offers message threads but isn't among the platforms for this compaction form.